`handle_tool_search(query, top_k=5)` processes Claude's calls to the `tool_search` meta-tool in the Python Claude Cookbook recipe "Tool search with embeddings" (November 24, 2025). It passes the query to the semantic search function `search_tools`, then converts each result into a `tool_reference` block holding the tool's name. The recipe's version also prints the matches; the core logic is below.

```python
def handle_tool_search(query: str, top_k: int = 5) -> list[dict[str, Any]]:
    results = search_tools(query, top_k=top_k)
    tool_references = [
        {"type": "tool_reference", "tool_name": result["tool"]["name"]} for result in results
    ]
    return tool_references
```